An open-source maintainer, Arjun, runs his project's builds on GitHub Actions. He wants to see what the record looks like when an Anthropic organization trusts that service as an identity provider, so he can compare it with his own organization's entry.

The example response of the Claude API's beta Get Federation Issuer endpoint shows this case. A federation issuer is an external OIDC identity provider that the organization trusts, and the example registers GitHub Actions with these values:

```json
"issuer_url": "https://token.actions.githubusercontent.com",
"name": "github-actions"
```

The `issuer_url` deserves the closest look, because it must match the JWT `iss` claim exactly. Arjun retrieves his own entry with `GET /v1/organizations/federation_issuers/{federation_issuer_id}`, supplying its `fdis_...` ID. He authenticates with an OAuth access token that has the `org:admin` scope, as Admin API keys are not accepted.